Data analysts at a sports-statistics company rarely leave the command line, and they want to sign in from there to the self-hosted Claude Managed Agents server that runs their match-report agents. The server trusts two identity providers, one for employees and one for stringers.

Terminal login is configured inside an `auth.issuers` entry. `login_client_id` holds the client ID of the application that the login uses. It has no default, and only one issuer can set it, so the team picks the employee provider.

```yaml
    login_client_id: stats-terminal
    login_scopes: [openid, profile]
```

`login_scopes` lists the scopes that the login requests. Left out, it is `[openid]`. The field needs `login_client_id`, so the stringers' entry has no use for scopes of its own.